**What is the worst a ticket could cause with these tools?**

For a Claude Managed Agents (beta) support agent whose built-in tools are limited to drafting and help center lookup, a ticket that triggers the writing or fetching tool gets one of two results: a file in the sandbox changes, or a help center page opens. Those outcomes do not require a person's approval on each call, so `always_ask` is unnecessary. The narrow reach depends on restricting the fetch tool's domains, shown in Python:

```python
{
    "name": "web_fetch",
    "enabled": True,
    "allowed_domains": ["help.example.com"],
    "permission_policy": {"type": "auto"},
}
```

The resulting policies are `auto` on `web_fetch` and `write`, and `always_allow` on `read`.